On his first day at a new employer, a mobile developer wants to bring his familiar tools into Claude Code. He runs `claude mcp add-from-claude-desktop`, selects four servers, and sees all four reported as not imported. He then tries `/import`, and the MCP servers fail there too.

His company's managed settings set `strictPluginOnlyCustomization` to `true` or to a list that includes `mcp`, so only plugin-provided MCP servers are allowed. Both commands give the same reason: "Cannot add MCP server: your organization's managed settings allow only MCP servers that plugins provide."

`claude mcp add-from-claude-desktop` reports every selected server as not imported with that reason. `/import` prints the message for each MCP server it tries to add, but it still brings in the other items it found. To get the servers, he installs a plugin that provides them or asks his administrator.